Cost and waiting time both rise as a prompt to Claude grows. An application that attaches a full financial report to every question pays for that large prompt and waits longer for it to be processed each time. Trimming the prompt to the few parts of the report that a question needs cuts both the expense and the delay. Retrieval Augmented Generation, or RAG, is the technique that delivers these smaller prompts.